A junior help desk technician is told to check how staff accounts reach Claude. He clicks around the Microsoft Entra Admin Center, opens an app named after Claude, and sees token settings but none of the account-sync settings that he was sent to find.

Entra has two separate admin areas, and IT admins frequently go to the wrong one. The Claude SCIM provisioning app lives under Enterprise applications; it is the app with a Provisioning section. The SSO/OIDC app, which handles single sign-on, lives under App registrations. "Enterprise applications" is Microsoft's term for integrated apps and is unrelated to the Claude plan.

To edit provisioning mappings, he should open Enterprise applications. To check an OIDC app's token claims, he should open App registrations → Token configuration. The distinction matters when fixing email mismatches on Claude Enterprise plans or Console organizations using SCIM provisioning (not Team plans).